The `conditions` list is the advanced format for hookify rules, meant for complex rules in Anthropic's hookify plugin that check more than one thing. It takes the place of the single `pattern` used by simple rules. Every entry has a `field` (what to check), an `operator` (how to match) and a `pattern` (the pattern or string to match). All conditions must match for the rule to trigger.

```yaml
conditions:
  - field: file_path
    operator: regex_match
    pattern: \.env$
  - field: new_text
    operator: contains
    pattern: API_KEY
```